Scope, quality bar and baseline are the three things established at the start of a preserved-thinking migration, the work of stopping a Claude API integration from invalidating `thinking` blocks on models such as Claude Fable 5.2. They come from the request and the repository where those answer the question, and from the user otherwise. All three go at the top of the migration report, though the baseline may be marked pending at first.